After installing the Zoom plugin for Claude, a freelance app builder looks for a way to call up its Android support-center guidance directly, as he does with `/start` or `/debug-zoom`. The `contact-center/android` skill, which covers the Zoom Contact Center SDK for Android, is not set up for that: its frontmatter marks it as not user-invocable and lists trigger phrases instead.

```yaml
user-invocable: false
triggers:
  - "contact center android"
  - "zcc android"
  - "zoomccinterface android"
  - "zoomccchatservice"
  - "zoomccvideoservice"
  - "releasezoomccservice"
  - "android rejoin"
```

There are seven triggers in all. Three pair a product or class name with "android", three are lowercase service identifiers, and one names the rejoin scenario. These phrases are the ones the skill declares for matching his Android questions.